**Does fallback guarantee an answer when I enforce a schema?**

*I'm new to this. My extraction job on the Claude Messages API uses structured outputs, and another service uses strict tool use. If I add `fallbacks`, can I delete my refusal-handling code?*

Keep that code. Server-side fallback is the beta feature in which the API retries a refused request on a different model, and it has a limit around schemas: a request that uses structured outputs or strict tool use can come back as a refusal with no further fallback attempt. Both of your services should go on checking whether `stop_reason` is `refusal`. The specific cases appear under "Structured outputs and strict tool use" on the "Server-side fallback responses" page of Anthropic's documentation.